After a research project ends, a university lab's IT administrator finds the ID of an old spending cap in his notes. He wants to check what it is, then remove it if nobody needs it.

In the Claude API's beta Spend Limits endpoints, a single spend limit is addressed by placing its ID at the end of the path, in the position marked `{spend_limit_id}`. Two operations use that path:

```
GET    /v1/organizations/spend_limits/{spend_limit_id}
DELETE /v1/organizations/spend_limits/{spend_limit_id}
```

Get Spend Limit, the `GET` request, retrieves a spend limit by ID. Delete Spend Limit, the `DELETE` request, deletes it. Since the path is identical, the method alone decides whether the limit is read or removed. The administrator substitutes his noted ID, sends `GET` to look at the limit, and sends `DELETE` once he has confirmed that it should go.